Sam curates an internal catalog of forty Claude Code skills and tracks each one's owning team and category in a spreadsheet that is always out of date. He wants those details stored with each skill, where his catalog script can read them.

The `metadata` field in the `SKILL.md` frontmatter fits. It is a free-form YAML map for his own key-value data, such as entitlement or catalog fields, read from the file by his own tooling.

```yaml
---
name: invoice-check
description: Check invoices for missing fields
metadata:
  owner: finance-tools
  category: accounting
---
```

Claude Code doesn't act on the contents, so any behavior based on them has to come from Sam's script. The value must be a map, because Claude Code drops one that isn't. He should also avoid reusing frontmatter field names such as `paths` as keys.